Kenji, a release engineer, relies on Claude Code's auto mode, where a classifier reviews actions so he isn't asked about each one. He has enabled Code Mode, the experimental feature in which Claude writes JavaScript that makes several tool calls, and he assumes every edit in the script gets its own review.

It doesn't work that way. In auto mode with Code Mode, the classifier reviews each piece of code once, before it runs, and not each tool call inside it. It can't see values computed at run time, such as a file path the code pulls from search output. For calls he must control, Kenji keeps permission rules or `PreToolUse` hooks in place. Auto mode can also still prompt him for some calls, for example calls in code that he approved himself after repeated classifier blocks.